An Enterprise admin who wants to cap spending after members move to a combined chat and Cowork workflow can rely on the controls already in place. Limits on spend are available per organization, per group, and per member, and they cover the new unified Claude experience, where each conversation begins as a chat and continues in a cloud sandbox when a task needs to run code or work with files. Billing for that experience remains based on usage. In admin settings it's labeled Chat and Cowork unified.